**Q: Do I have to fill in `configs` for every browser member? Also, is `{}` different from leaving it off?**

No to both. On the `browser_toolset_20260801` entry in the beta Claude Messages API, `configs` is sparse: it holds overrides keyed by member name, and you include only the members (such as `find` or `hover`) that you want to change. Any member whose key is missing runs on its defaults.

Leaving `configs` out, setting it to `null` and sending an empty object all mean the same thing. These three entries are equivalent:

```json
{"type": "browser_toolset_20260801"}
```

```json
{"type": "browser_toolset_20260801", "configs": null}
```

```json
{"type": "browser_toolset_20260801", "configs": {}}
```